A team that reaches Claude through a cloud provider may wonder whether Claude can act on webpages in the team's own browser there. It can on Claude Models on Google Cloud, whether Google managed or Anthropic managed, on Amazon Bedrock with bedrock-runtime included, on Claude Platform on AWS, and on Microsoft Foundry, just as on the Claude API. Across all of them, the browser use tool is marked stable.